**Last step of moving self-hosted Claude Managed Agents sandboxes to `runc`: what do I run, from where, and is there a catch?**

Change to the top directory of the archive for your server's release and update the sandbox chart:

```bash
helm upgrade cma kubernetes/chart --namespace cma -f cma-values.yaml --wait
```

By then, `cma-values.yaml`, the sandbox values file, should already name the `runc` RuntimeClass. If this is a first install, use `install` in place of `upgrade` and leave the rest of the command unchanged.

The catch applies to existing Amazon EKS installs. There, the command removes the `gvisor` class, so hold off until you're finished with the sessions that use it. Afterward, run a session and check that its sandbox pod uses `runc`.